Suppose Claude has read a Google Sheet from your Drive and you now want it to edit that sheet. Having the Google Drive connector is not the route for that request. Open the Connectors directory in Claude (claude.ai/customize/connectors) and connect the separate connector that matches the file type: Google Sheets for a spreadsheet, Google Docs for a document, or Google Slides for a presentation.